The Equity Research Initiation Report Template, part of the initiating-coverage skill in Anthropic's anthropics/financial-services repository, reserves Page 2 for a table of contents. Its main entries run in this order: Executive Summary; Investment Thesis & Risks; Company Overview; Growth Outlook & Drivers; Financial Analysis & Performance; Industry Overview & Competitive Landscape; Valuation Analysis; and Appendices & Disclosures.